**Path placeholders in the `sentry-api` endpoint reference**

The endpoint reference of the `sentry-api` skill, in Anthropic's claude-tag-plugins repository, writes Sentry REST API paths with four placeholders. `{org}` is the organization slug, a string such as `acme`. `{project}` is the project slug, a string such as `backend`. `{issue_id}` is the issue's numeric ID, and `{event_id}` is the event's 32-hex-character ID. The reference adds that most endpoints accept a trailing slash and a few require it.

```
/api/0/projects/{org}/{project}/
/api/0/organizations/{org}/issues/{issue_id}/
```